Adding another customer to zero data retention (ZDR) takes a Claude Platform vendor four actions: create a user profile, send an enrollment link, check whether Anthropic approved the customer, and move its traffic. The two earlier actions, traffic separation and acceptance of the Platform Zero Data Retention terms, are one-time work and aren't redone per customer. Together the six steps form the path in which end customers (the vendor's customers) apply to Anthropic directly for ZDR on Covered Models.